**`tools`, `system`, `messages`: the order of the cached prefix**

`tools`, `system` and `messages` are hashed in that sequence when prompt caching processes a Claude Messages API request. Tool definitions form the first part of the prefix, the top-level system prompt comes second, and the conversation comes last. The cache is hit only if this prefix is identical to that of a recent request, byte for byte, up to the cache breakpoint, which marks where the cached portion ends.